**Q: Do Claude models know how much context they have left, or are they just guessing?**

Two models are given that information: Claude Sonnet 4.5 and Claude Haiku 4.5. The capability is called context awareness, and it means the model tracks its remaining context window over the course of a conversation. On a long-running task, either model can manage its work against the space that actually remains instead of guessing at the number of tokens left. Context awareness is limited to those two models in the Claude API, so don't assume another Claude model has it, even a newer one. Note that Claude Sonnet 4.5 is retired on Anthropic-operated platforms.